REVIEW.md of the Anthropic Terraform provider tells reviewers to report a stored credential, one that reaches the state file or a saved plan, as a blocking finding. The severity is Important, the same as for a breaking change. The exception is a pull request that says why the attribute cannot be write-only. A finding of this kind names Secrets, the part of REVIEW.md about credentials, instead of a break class. It needs no case in `tools/tfcompat`, the tool behind the repository's `breaking-changes` CI job.